It is late, and Renaud, a solo consultant, is logged in to a client's bare server with only a shell. The client's invoicing agent seems to act differently from last month, and he wants to look at its versions without installing anything.

One curl command against the Claude API does it. List Agent Versions (beta, Managed Agents) is a GET endpoint, so the request needs no body. Renaud sets `AGENT_ID` to the agent's ID and `ANTHROPIC_API_KEY` to his key, then runs:

```bash
curl https://api.anthropic.com/v1/agents/$AGENT_ID/versions \
    -H 'anthropic-version: 2026-10-21' \
    -H 'anthropic-beta: managed-agents-2026-04-01' \
    -H "Authorization: Bearer $ANTHROPIC_API_KEY"
```

The key travels as a bearer token in the `Authorization` header. A 200 response contains the versions in `data`, up to 20 per page by default, and a `next_page` cursor that is null when nothing further remains.